# Troubleshooting Claude Code on Microsoft Foundry

## Claude Code refuses the resource setting when I send a message

Check the value of `ANTHROPIC_FOUNDRY_RESOURCE`. Claude Code does not accept a URL or a host name there, and the refusal comes when a message is sent. The variable takes the Microsoft Foundry resource name and nothing else.

```bash
# Refused: this is a host name
export ANTHROPIC_FOUNDRY_RESOURCE=my-resource.services.ai.azure.com

# Correct: the resource name alone
export ANTHROPIC_FOUNDRY_RESOURCE=my-resource
```

## My API key or my `az login` session is not being used

Look for `ANTHROPIC_FOUNDRY_AUTH_TOKEN` in your environment. This variable holds a bearer token, and it ranks above both `ANTHROPIC_FOUNDRY_API_KEY` and the Azure SDK default credential chain, the mechanism that picks up an `az login` session. Remove the token variable if you mean to use one of the other methods. To use the credential chain, leave the API key variable unset as well.

## The `/logout` command is not available

This is expected. With Microsoft Foundry, Azure credentials handle authentication, so Claude Code does not offer `/logout`.

## I want Foundry in the Code tab of the Claude Desktop app

The Desktop app has its own configuration for Microsoft Foundry. If your organization installed the app, your administrator is the person who configures it, so send the request there. If you install the app yourself, work through the single-machine setup steps and fill in the Microsoft Foundry connection and model values.